**Can the Franklin Templeton connector in Claude see my portfolio, place a trade, or tell me what I should buy?**

It does none of those things. Franklin Templeton Funds and Insights, a plugin listed in the Claude marketplace, does not access client accounts, holdings or transactions, so your own positions and account history are outside its reach. It also does not execute trades. As for recommendations, the content it returns is informational and is not personalized investment advice. What it does offer is read-only access to public Franklin Templeton fund information, fund document links and published investment insights, which you can ask about or search.